Every request from a tabletop adventure generator started failing with a 400 error the moment its developer pointed it at Claude Sonnet 5. The messages were unchanged. The request still carried `temperature` and `top_p`, which had been set long ago to make dungeon descriptions less repetitive.

Those sampling parameters cause the failure. Claude Sonnet 5 returns a 400 error when a request sets `temperature`, `top_p` or `top_k`. The restriction is new for Sonnet-class models, so code migrated from an earlier Sonnet model can trip over it. The fix is to delete all three from the request. Tone and variety then come from instructions in the system prompt, for example:

```text
Give each room a different mood and opening image. Vary sentence length and avoid reusing the same monsters or treasures.
```